**New to this. If I use Claude Code through a cloud provider, does it still send telemetry to Anthropic?**

By default, error reporting and telemetry to Anthropic are turned off when Claude Code runs on any of these four providers:

- Amazon Bedrock
- Google Cloud (Google managed)
- Microsoft Foundry
- Claude Platform on AWS

On those providers you don't need to change anything to get that default. Don't read it as total silence, however. Some traffic still reaches Anthropic on these providers, and there is a way to opt out. Also check which Google offering you use: the list covers Google Cloud (Google managed), the one selected with `CLAUDE_CODE_USE_VERTEX`.